**Managing keys and buckets for Claude on Google Cloud's Agent Platform**

A customer who runs Claude on Google Cloud's Agent Platform and wants to manage a user profile's encryption keys and storage buckets works with two settings. Keys fall under the customer-managed encryption key control, named `cmek`. Buckets fall under the customer-owned storage control, named `storage`. In the Claude API, both are read and changed through the Data Controls endpoints for user profiles, which are in beta.